Checking for an `sk-ant-api01-` or `sk-ant-admin01-` prefix does not help when the failing request to Anthropic's Compliance API is a read of a flagged message. An API key is not the credential for that read. If it comes back as a bare 404 `Not found`, replace the key, and keep in mind that other causes can also produce a 404 there. The credential to send is an access token for flagged messages.